Each morning, a setup script for a menu-costing agent writes a fresh secrets file with newly typed passwords. Its author suspects that there is a cleaner way.

The Docker Compose stack for self-hosted Claude Managed Agents, a development setup, reads its secrets from a `.env` file beside `docker-compose.yml`. A `.env` from an earlier run should be kept, so the script has to skip creation when the file exists. When there is none, this command creates it, and `openssl` generates the random values:

```bash
(umask 077; set -C; cat > .env) <<EOF
CMA_PG_USER=cma_server
CMA_PG_PASSWORD=$(openssl rand -hex 32)
ANTHROPIC_API_KEY=sk-ant-...
CMA_SERVER__API_KEY=$(openssl rand -hex 32)
CMA_STORE__CREDENTIALS_ENCRYPTION_KEY=$(openssl rand -base64 32)
EOF
```

One value is left to fill in by hand. The author opens `.env` in an editor and replaces `sk-ant-...` with the real Claude API key. The encryption key uses `-base64 32`, while the password and the server API key use `-hex 32`.